**Must I cast my way around missing fields once a TypeScript async tools program calls `client.beta.messages.create`?**

Casts aren't needed. The beta types in the TypeScript SDK for the Claude API already include `status` on tool results and the wait tool (`wait_20261101`). Switch the call, then rename the program's types to these four:

- `Anthropic.Beta.BetaToolUnion` for the entries in `tools`
- `Anthropic.Beta.BetaMessageParam` for the entries in `messages`
- `Anthropic.Beta.BetaToolResultBlockParam` for tool results, including ones with `status: "running"`
- `Anthropic.Beta.BetaContentBlock` for response content

Nothing else in the program's async handling changes. The reason to switch is some other beta feature, such as server-side `fallbacks`, whose beta header you must send. Async tools themselves need no beta call or header.